Finding all parcels within 200 meters of a flood zone and ranking the ten largest by area is one way to show spatial analysis done through Claude. Another request goes further in one ask: put last month's bridge inspections on a map, flag those rated poor, and produce a PDF report containing the inspector photos and notes. These two examples come from the Claude marketplace listing for the GIS Cloud plugin, under "Through analysis" and "End to end, in one ask."